`disabled_features` is a setting of the Claude for Office add-in that holds a single flat list, so a feature is either on or off for everyone:

```
disabled_features='skills.authoring'
```

`access_policies` has the same off switch and adds conditions and effects. It can turn a feature off only on certain documents, and with `"effect": "allow"` it can turn a feature off except for approved documents. It can also attribute a block in UI copy and telemetry through a per-statement `description` and source, an area where `disabled_features` is limited.